**TypeScript and Python Compared: The Two Paths of `/new-sdk-app`**

`/new-sdk-app` is a command in the Agent SDK Development Plugin (`agent-sdk-dev`), published in the `anthropics/claude-plugins-official` repository. It directs Claude to build a Claude Agent SDK application in either TypeScript or Python, and several of its instructions split by language.

*Package manager.* Claude is told to use whichever package manager the user prefers. The command lists npm, yarn and pnpm for TypeScript, and pip and poetry for Python. One rule applies regardless of language: Claude must check whether a directory or file already exists before creating it.

*Code check.* A TypeScript project is type-checked with `npx tsc --noEmit`, and every type error has to be fixed. A Python project gets a check that its syntax and imports are correct. Neither project counts as complete until its code passes.

*Verifier agent.* Once the files exist and the dependencies are installed, Claude launches an agent that validates the setup. The agent's name depends on the language: `agent-sdk-verifier-ts` handles TypeScript, while `agent-sdk-verifier-py` handles Python.

*Running the agent.* After setup is complete and verified, Claude explains to the user how to set the API key and how to start the new agent. TypeScript offers two ways to launch it:

```bash
npm start
```

```bash
node --loader ts-node/esm index.ts
```

Python has one:

```bash
python main.py
```